**I've spent a while tuning my CLAUDE.md by hand. If I install CLAUDE.md Management, it's going to rewrite the file automatically, isn't it?**

No. The CLAUDE.md Management plugin from the Claude marketplace shows you its proposed changes as diffs, meaning a view of what would differ from your current file, and it applies them only with your approval. Proposals come from two tools in the plugin. The claude-md-improver skill proposes targeted additions after auditing your CLAUDE.md files, and the `/revise-claude-md` command suggests updates drawn from a session's learnings. A change you don't approve is not applied to your file.